Creating, updating or archiving a workspace on Claude Platform on AWS does not require an Admin API call such as `POST /v1/organizations/workspaces`. Someone who prefers a console has two choices: the AWS Console, or the Claude Console when holding the Admin role. For encryption keys, the console in which they can be registered and attached is the Claude Console.